**Q: We're porting an agent from TypeScript to C#. The old code stamps `cache_control` on tool results mid-loop. What's the C# equivalent?**

The C# SDK has none right now. Its tool runner, the beta helper that executes tools and manages the Claude API request loop, builds each `tool_result` block internally and offers no hook for altering it. Modifying results before they're appended, including adding `cache_control` to enable prompt caching, is therefore not currently supported.

That differs from TypeScript, where `runner.generateToolResponse()` hands you the result to mutate. For failures, C# does give you some control: throwing `BetaToolError` inside the tool body sets the content of the error result.